Someone at an existing customer has been reading the help page for one particular capability, and a colleague of theirs signed up for next month's webinar. The account executive who owns the relationship asks how much weight these deserve.

Both appear as 2nd-party community signals in the "Common Room Signal Types — Interpretation Guide," which ships with the Common Room plugin's account-research skill. "Documentation viewed (specific page)" means the person is researching a specific feature. The guide rates it high value on one condition: that the page is tied to an expansion area. "Event registration/attendance" is described as a strong engagement and intent signal. The executive should check whether the documented feature matches an area where the account could expand, since that decides its value, and count the webinar sign-up as strong evidence of engagement and intent.